A dependency bot at a sports-statistics company opens one pull request per package. This week it proposes the core Anthropic SDK upgrade for the TypeScript, C# and Java services, leaving the cloud-platform add-ons for separate merges.

For the move to Claude API version `2026-10-21`, the team should combine them. Anthropic's companion packages for Bedrock, Vertex, Foundry, AWS and Google Cloud move in the same upgrade as the core SDK:

- TypeScript: companions to v1, with `@anthropic-ai/sdk` 1.0.0
- C#: companions to 1.0.0, with `Anthropic` 13.0.0
- Java: companions to 3.0.0, with `anthropic-java` 3.0.0

Splitting has costs. TypeScript ends up with a second, older copy of `@anthropic-ai/sdk`, and an older C# companion installs but can fail when it runs. Amazon Bedrock calls to models numbered 4.6 or lower stay on their current SDK version.